**If the weights behind a Claude model ID are frozen, what's left that could make its behavior shift at all?**

The serving infrastructure, meaning the systems that surround the model. It includes components such as the request router, the safety classifiers and the sampling logic. The weights for an ID like `claude-opus-4-8` stay fixed, but these components can change over time.

Now and then such an update produces minor differences in observable behavior while the model ID and weights remain the same. When a previously stable Claude model ID starts behaving in a way you didn't expect, an infrastructure update is the most likely explanation. A changed model isn't, because Anthropic ships updated versions under new IDs.